**Q: When Claude is free to skip my tool, how does my code tell whether it answered or asked for the tool?**

Check a content block's `type`. With `tool_choice={"type": "auto"}`, where Claude decides whether to call a tool, the Claude Cookbook "Tool choice" notebook inspects the last block of the response from the Anthropic Python SDK:

```python
last_content_block = response.content[-1]
if last_content_block.type == "text":
    print("Claude did NOT call a tool")
    print(f"Assistant: {last_content_block.text}")
elif last_content_block.type == "tool_use":
    print("Claude wants to use a tool")
    print(last_content_block)
```

A type of `"text"` means Claude answered without a tool, and `"tool_use"` means it wants to use one. The notebook runs on Claude Haiku 5.5, which may return thinking blocks before the `tool_use` block, so rely on type rather than position.